If a task is complex, demands strong reasoning, and the quality of the result matters more than how fast or how cheaply it arrives, the decision among Claude's three model families points to the most intelligent one. That model is Claude Opus. Projects with other priorities have other options: Claude Haiku when speed matters most, and Claude Sonnet when balance is needed.